Knowing who will be at an industry event, and which attendees are customers or prospects worth understanding, is the aim of one research routine at Zapier. Ahead of such events, Claude looks into attendees through Zapier's CRM and web search and supplies instant context. The routine belongs to Reid Robinson, Zapier's Lead Product Manager of AI, who pairs Claude with Zapier's MCP (Model Context Protocol) integration, as Anthropic's case study recounts.